Whether the older computer tool is rejected depends on both model and platform. Claude Sonnet 5.6 and Claude Opus 5.6 refuse `computer_20251124`, Claude Opus 5.5 refuses it on the Claude API, and Claude Mythos 5.2 and Claude Fable 5.2 refuse it on any platform other than Amazon Bedrock. The 400 reads `does not support tool types: computer_20251124`. Migration means dropping the beta header, the `name` and the display size, adapting the agent loop to handle member tool calls, and declaring `{type: "computer_toolset_20260801"}`.